**Q: What exactly do I hand the agent to kick off one Agent Skill eval run?**

Four things: the skill path, the test prompt, any input files and the output directory. Instructions for a run that uses a skill named `csv-analyzer` look like this:

```
Execute this task:
- Skill path: /path/to/csv-analyzer
- Task: I have a CSV of monthly sales data in data/sales_2025.csv.
  Can you find the top 3 months by revenue and make a bar chart?
- Input files: evals/files/sales_2025.csv
- Save outputs to: csv-analyzer-workspace/iteration-1/eval-top-months-chart/with_skill/outputs/
```

The baseline run, which you compare the skill against, uses the same prompt with two changes. Leave out the skill path, and save the results to `without_skill/outputs/`.